Models that keep previous thinking blocks hold on to the reasoning from a completed tool use cycle after the next `user` turn begins. On the Claude API this is the default for Claude Opus 4.5 and later Opus models, Claude Sonnet 4.6 and later Sonnet models, Claude Haiku 5.5, Claude Fable 5.2, 5.1 and 5, and Claude Mythos 5.2, 5.1, 5 and Mythos Preview. The block no longer has to stay in context at that point, but it does unless the developer removes it with thinking block clearing.